To get an answer that comes with its SQL, an analyst needs Claude Cowork to read the semantic layer and execute queries on the lakehouse, and the Databricks connector provides that access. Sometimes a question reaches beyond what the semantic model covers so far. For those cases Cowork can go straight to the warehouse through the Snowflake connector, an optional addition for ad-hoc data questions.